**I'm new to the Claude Agent SDK for Python repo. If I don't have an API key set up, the end-to-end tests will just get skipped, right?**

No, they fail. The end-to-end tests in the `e2e-tests/` directory of the Claude Agent SDK for Python require a valid Anthropic API key, and they do not skip when it is missing. Without `ANTHROPIC_API_KEY` in the environment, you get the error "ANTHROPIC_API_KEY environment variable is required". Export the key in your shell before starting the test run:

```bash
export ANTHROPIC_API_KEY="your-api-key-here"
```

Replace the placeholder with your own key. These tests run against the actual Claude API.